**Q: As the reviewing professor, can I tell from the output how much of a draft was the student's own work and how much came from the legal-clinic plugin?**

Yes. The draft skill in Anthropic's legal-clinic plugin (claude-for-legal repository) tells Claude to include a disclosure in every output, whichever pedagogy posture is active. The posture is the supervisor's setting for how much Claude writes, and it can be `assist`, `guide` or `teach`. The line follows this template:

> **Pedagogy mode: [assist/guide/teach]** — set by your supervisor's guide. This means I [description of what the student did vs what the skill did].

The first bracket names the active mode, and the second is filled with an account of the student's part versus the skill's part.